# Test plan: verifying web restrictions in a multiagent session

**System under test.** A Claude Managed Agents session (beta, header `managed-agents-2026-04-01`). The session's agent sets `allowed_domains` on `web_fetch` to `example.com`. Two agents appear in the `predefined_agents` list of `subagents`: Reader sets `blocked_domains` to `shop.example.com`, and Indexer sets `allowed_domains` to `docs.example.com`.

**Case 1: blocking inside an allow list.** Have Reader fetch `docs.example.com` and then `shop.example.com`. The first is permitted, since Reader retains the session agent's allow list. The second should yield an `agent.tool_result` event with `is_error: true` and the code `url_not_allowed`.

**Case 2: replacing a list.** Wait until the session is idle, then update the session's tools so that `web_fetch` allows only `example.org`. The replacement should hold for the remainder of the session.

**Case 3: timing.** Check each thread after the update. A thread is expected to enforce the new list starting with its next turn, so Reader's next fetch of `docs.example.com` should fail.

**Case 4: no overlap.** The update leaves a listed agent's own lists alone, so Indexer still allows only `docs.example.com`. That list has nothing in common with `example.org`. Expect `web_fetch` to remain available to Indexer while every call returns `url_not_allowed` with text including `no domain is permitted`; the tool description states this to the model as well. Production configurations avoid this state by keeping a listed agent's `allowed_domains` within those of the session's agent.

**Out of scope.** In an outcome-driven session the grader has neither `web_search` nor `web_fetch`, whatever these settings say, so the plan includes no web case for the grader.